Hotels, flights, activities, events and dining each have their own search tool in one Claude travel plugin, for a total of five. The tools are named `search_hotels`, `search_flights`, `search_activities`, `search_events` and `search_dining`. They belong to AUTONOMAD, whose Claude marketplace listing says it finds real flights, hotels and tours when a user tells Claude the trip they want.